Workload Identity Federation setup applies to workloads that call the Claude API directly. The feature lets such a workload exchange a signed token from its own identity provider for a short-lived Anthropic access token. It is not the path for calling Claude through a cloud platform's own endpoint, where that platform's credentials are used instead. Claude Models on Google Cloud (Anthropic managed), for example, authenticates with Google Cloud credentials.